**Q: With other APIs I write a while-loop that fetches page after page. Must I build the same thing for `list()` calls in the Anthropic Python SDK?**

No such loop is needed. In the Anthropic Python SDK for the Claude API, iterating the return value of any `list()` call paginates automatically, so a plain `for` loop walks through every page. The trap is `.data`, which holds only the items of the current page. Code that wants the full set loops over the result itself. Message Batches make a good example:

```python
# Complete: covers all pages
all_ids = [b.id for b in client.messages.batches.list(limit=20)]

# Incomplete: current page only
page_ids = [b.id for b in client.messages.batches.list(limit=20).data]
```

The two lines differ only by `.data`, yet the second one misses whatever lies beyond the first page.